Amara runs infrastructure for an online retailer. Watching Claude Code split a migration among helper agents, she had a question: if the main agent sends a helper a message telling it to go ahead, does that count as her saying yes?

It does not. Claude Code 2.1.198 set out how subagents, the helper agents launched by another agent, handle such messages. A subagent now treats a message from the agent that launched it as normal task direction, so the launching agent can steer the work through its messages. Approval is a separate matter: an agent's message is still never treated as the user's approval. The changelog's word "still" marks this as a rule that the release kept in place.

In Amara's migration, the main agent can tell a subagent what to do next, while anything that needs her approval cannot get it from that message.